HTTP 201 is the status to expect when `https://auth.claude.com/v1/oauth/par`, the pushed authorization request endpoint of the Claude Platform OAuth beta, accepts a request. The response holds two values, `request_uri` and `expires_in`. What comes next is a browser step: the app directs the person to `https://auth.claude.com/oauth/authorize`. Exactly two parameters accompany that visit, the app's `client_id` and the returned `request_uri`.